Recovering after the server can no longer continue a stored conversation means resending everything, and only your application has the messages to do it. For that reason, code that sets the Messages API `thread` field by hand never throws away earlier turns, even though its continue requests send just the newest ones. It also remembers the most recent response `id`, which becomes `previous_message_id`. This local history and saved `id` are the bookkeeping that hand-written use of message threads (beta header `message-threads-2026-08-12`) requires.